**What is Salesforce in Claude?**

Salesforce in Claude is a plugin that Anthropic released in beta and built together with Salesforce. It brings a seller's accounts, opportunities, and pipeline into Claude, so the seller can work with their CRM data inside Claude. Access runs through the Salesforce permissions the seller already has. Anthropic describes the plugin as a way for sellers to research companies, prep for calls, review pipeline, and draft CRM updates. At release, Salesforce in Claude was labeled a beta.